Moving a marked customer's Claude requests, for models under the platform's zero data retention (ZDR) terms, over to 30-day retention is how a platform stops ZDR. A scheduled status check calls for that move when the customer has been `rejected`, when a formerly `active` customer has dropped back to `pending`, or when the customer reads `active` yet the `data_retention_exemption` feature has been stuck at `inactive` beyond a few minutes. The status in question is the value of `programs.efs.status`.